`evaluated_permission: "deny"` with no `evaluation` object beside it has a specific cause in Claude Managed Agents: the agent named a tool that isn't enabled in the session. The server denies such a call without evaluating any permission policy. Since `evaluation` is the object that names the policy behind an outcome, and no policy was consulted, the tool-use event leaves it out while still reporting the denial.